The find-creators skill, part of the Hermoso Creators & Affiliates plugin in the Claude marketplace, finds creators for a brand with Hermoso. It searches organic TikTok, Instagram Reels and YouTube for a niche. The creators who post about that niche are then listed alphabetically with their public counts, such as the number of posts found.